For "Anthropic could not assume the verify role", a **Test setup** message in Enterprise Frontier Safeguards (beta) storage on Amazon S3, one cause goes straight to your Anthropic account team: you changed the bucket name in the **Connect storage** dialog's command. When the AWS setup completed properly and the command ran exactly as shown, check whether an AWS organization policy blocks Anthropic. One policy that refuses Anthropic can make every check fail, and in that case the setup files need no change.